To count the tokens of a Claude API request that a customer will pay for through Linked billing (beta), you can leave its billing field in place. Keep `billing_policy` in the request and include the beta header `user-profiles-billing-2026-10-01`. Under that condition the field is accepted and has no effect on the call, because the token counting endpoint at `/v1/messages/count_tokens` ignores it.